**A 400 error or missing child organizations in a cost report**

A 400 error from the Claude API's cost analytics, or a parent-level report that lacks some child organizations, can come from the HIPAA readiness setting. Organizations that have it enabled cannot use the endpoint and receive a 400. Children that have it enabled are omitted from their parent's cross-organization report, and a parent whose child organizations all have it enabled gets a 400 instead of data. These rules belong to `GET /v1/organizations/analytics/cost`, the beta endpoint called Get Cost By Dimension.